So that a user can see the result of toggling hookify rules, Claude reports back with three groups: the rules now Enabled, the rules now Disabled and the rules left Unchanged. The report carries the heading "Hookify Rules Updated" and the note "Changes apply immediately - no restart needed". Showing it is the last step of the configure command in Anthropic's hookify plugin and follows the edits to the rule files.